**Q: I'm new to Claude Managed Agents on Amazon Bedrock. What's the smallest request that creates an agent?**

Send `POST /anthropic/v1/agents`, the beta Create Agent endpoint for Amazon Bedrock. Three body fields are required: `execution_identity` (an IAM role in your account), `model` (an inference profile ID) and `name` (a human-readable label).

```json
{
  "execution_identity": {"type": "aws_role", "role_arn": "<role ARN>"},
  "model": "us.anthropic.claude-sonnet-5-5",
  "name": "Release notes writer"
}
```

The rest can be left out: `description`, `mcp_servers`, `metadata`, `multiagent`, `skills`, `system` and `tools` are all optional. The endpoint also accepts two headers, both optional: `anthropic-version`, a string, and `anthropic-beta`, an array. You must sign in as an IAM role to make the call, because only such a caller can send the required role.